**Q: Our contractor has only been working for a few days. That's recent enough for the worker-classification skill to treat it as a new engagement, isn't it?**

It is not. The worker-classification skill in the employment-legal plugin of Anthropic's claude-for-legal repository has a prospective-only hard gate that runs before Step 1, its intake questions. The gate tells Claude to ask whether the work has already started, for any period of days, weeks, months or years. If the engagement exists in any form for any duration, the instruction is to stop, output a block headed "Out of scope — existing arrangement" and wait for a response. A few days of work is enough to trigger that stop. If the answer is no and the work has not begun, the skill has Claude proceed to load context.